Is the certificate authority (CA) that your install uses actually active on the tunnel? That question is worth answering when the proxy of a Claude Enterprise MCP tunnel logs `tls handshake failed` on every request, because an inactive CA is one cause. Start by printing the CA's fingerprint. Then have an Owner open the tunnel's page in claude.ai and match the fingerprint against **Certificates**. For research preview tunnels, the check is valid on release 3.0.0 or later.